Marcus calls Claude Code hundreds of times a day from a shell script that summarizes build logs. He wants each run to start quickly and to avoid side requests he has no use for, such as naming a session he will never look at.

Two changes in Claude Code 2.1.277 (September 18, 2026) apply to headless runs, which are started like this:

```bash
claude -p "Summarize the failures in build.log"
```

First, the release removed the background Haiku request that generated an automatic title, for `claude -p` runs launched outside an SDK or IDE. His plain shell script meets that condition. Second, it improved session start-up for SDK and headless (`-p`) use: the first turn stopped waiting on the per-directory CLAUDE.md lookup. Marcus can confirm his build machine's version with `claude --version`.